A code-review bot records the URL and headers of each call it makes to Claude, using callbacks attached to its custom HTTP client. Before upgrading the `anthropic` Python SDK from 0.x to 1.x, its owner asks what kind of objects those callbacks will receive.

SDK 1.x hands back types from `httpx2`, the maintained fork of `httpx`, and their attributes are identical to the old ones. This covers:

- the `request` and `response` arguments passed to `http_client` event hooks
- `APIStatusError.response` and `APIConnectionError.request`
- `.http_response`, `.headers` and `.url` on raw and streaming responses
- `cast_to=httpx.Response` on the low-level `client.get/post/...` methods

The bot's callbacks only read attributes, so their bodies work unchanged. The edits are limited to annotations and `isinstance` checks that name an `httpx` class, for example `httpx.Request` becoming `httpx2.Request`.